"Which hostname do I put in the config?" asks the backend developer of a veterinary clinic app. Claude needs to reach an appointment server on the clinics' private network, a colleague has already created the link in the Claude Console, and nobody wrote down the address.

That link is an MCP tunnel, a Claude Platform feature in research preview (access is by request) that routes traffic to MCP servers running in a private network. Opening the tunnel in the Console brings up its detail page, which has two sections. **Connection** shows the tunnel's domain and token, and **Certificates** lists the CA certificates registered on it.

The developer copies the **Domain** value, which is assigned automatically in the form `abcd1234.tunnel.anthropic.com`. The routes of the proxy running in the clinics' network are subdomains of that domain, so a route could live at `wiki.abcd1234.tunnel.anthropic.com`.